The Zoom plugin for Claude groups its inventory of the Zoom Contact Center API, in `contact-center.md`, under 25 tags. In the order of its index they are Address Books, Agent Statuses, Asset Library, Call Control, Campaigns, Dispositions, Engagements, Flows, Inboxes, Logs, Messaging, Notes, Operating Hours, Queues, Recordings, Regions, Reports V2 (CX Analytics), Reports (Legacy Reports), Roles, Routing Profiles, Skills, SMS, Teams, Users and Variables.